# One shortcut, three destinations: Cmd+F6 in Claude Docs

In Claude Docs, Cmd+F6 (Ctrl+F6 on Windows) moves focus from the text to nearby controls. Which controls it reaches depends on the cursor and the selection. Return, used below, is labeled Enter on Windows keyboards.

**Selected text.** The shortcut goes to the formatting toolbar. The Left arrow and Right arrow keys move between its buttons, Home and End reach the first and last, Return or Space uses a button, and the Down arrow opens a button's drop-down. Either Escape or Tab returns to the text.

**A table cell, with nothing selected.** Focus moves to the table's "More actions" button. Pressing Return there opens a menu for commenting on the table, reacting to it, or deleting it. Adding a row needs no such trip, since Tab in the last cell adds one and Cmd+Z (Ctrl+Z on Windows) takes it away again.

**An image, video, or chart.** Moving the cursor onto one of these with the arrow keys selects it as a single object. The shortcut then moves to the object's buttons, and Escape goes back to the text. Typing while an object is selected replaces it, and Cmd+Z (Ctrl+Z on Windows) brings it back.

Images have their own "More actions" button, which leads to alt text, a description of the image for people who can't see it. Reach the button with the Left arrow or Right arrow and press Return. In the menu, move to "Edit alt text" with the Down arrow or Up arrow and press Return again. After typing the description, press Return to save it or Escape to cancel.